**The Production Lens: What Creative Work Costs to Make**

Claude Academy's course AI Fluency for Creative Work teaches the Production Lens as a method for analyzing creative work from the side of making it. The lens has two components, Production Constraints and Technological Complexity.

Production Constraints are the baseline costs of producing a piece of creative work. The course counts three: Time, Effort and Resources. A learner uses them to break the total cost of a project into parts that can be examined one at a time.

Technological Complexity is the second component. It describes how technology acts on those three constraints. The first component says what the work costs, and the second says what happens to Time, Effort and Resources once a tool is involved.

The central claim about technology is that it seldom just shrinks a constraint or takes it away. More often it rearranges the constraints. A tool can bring one cost down while it pushes another up, moves a third to a different place in the project, or adds a cost that did not exist before. For that reason, describing a tool only by what it saves leaves out part of its effect.

The Production Lens is one of two lenses that AI Fluency for Creative Work provides for examining a creative practice. The other is the Value Lens. A learner who finishes the Production Lens lesson has both, and the lesson that follows introduces the 4D Framework.